**Q: My guess is that Cox Communications' leaders just wanted better software to speed up what marketers were already doing. Was that the ask?**

No, leadership specifically asked for something else. Eric Pace, who leads Cox's AI Center of Excellence, had been fielding one request for five years, according to a Claude case study dated June 29, 2026. He put it this way: "We want actual marketing automation," and added, "not automated steps in the flow, not more SaaS applications that make it easier for humans to do what they're already doing." SaaS means software as a service. The case study says the building blocks for the kind of automation leadership wanted did not exist until recently.